After every restart, a warehouse inventory agent on Claude Fable 5.2 lists its tools in a different sequence, since they come out of an unordered registry. An engineer starts writing code to persist the original sequence for each conversation, fearing that Claude's earlier reasoning will be thrown out.

Preserved thinking does not require that code. On Claude Fable 5.2 the `signature` of a `thinking` block records the set of `tools`, and the check compares them as a set keyed by name. Their position in the array is ignored, and a tool field left at its default is no difference either. The migration script `prefix_diff.py` applies the same rule.

Membership and content still matter. A tool list that grows when a plugin connects, or a description that gains today's date, is an edit that loses later reasoning (`drop_block`) or fails the request (`error`).